**Comparison: What Windsor.ai for Paid Media Can Change on Each Platform**

The Windsor.ai for Paid Media plugin for Claude lists a different set of changes for each ad platform. The table groups them by what can be created, what can be paused or enabled, and a selection of other edits.

| Platform | Create | Pause or enable | Other listed changes |
|---|---|---|---|
| Google Ads | Search campaigns, ad groups, responsive search ads, sitelinks, callouts | Campaigns, ad groups, ads | Add, pause or remove keywords; add or remove negative keywords; build Customer Match lists; set budgets and bidding |
| Meta Ads | Campaigns, ad sets, and image, video and click-to-message ads | Yes | Duplicate ad sets; edit targeting, bids, schedules, ad copy, images and buttons; set budgets and spend caps; boost posts |
| LinkedIn Ads | Ads from existing posts | Campaigns, ads | Set budgets, schedules and targeting |
| TikTok Ads | None listed | Campaigns, ad groups, ads | Set budgets |
| Microsoft Ads | None listed | Campaigns, ad groups | Set budgets |
| Amazon Ads | None listed | Sponsored Products campaigns | Set daily budgets |

Google Ads and Meta Ads are the two platforms where the marketplace listing includes campaign creation. LinkedIn Ads sits in the middle, since its one creation item is an ad made from a post that already exists. TikTok Ads and Microsoft Ads share a short list and differ in one respect: pausing or enabling individual ads is listed for TikTok Ads only. Amazon Ads has the narrowest entry, which names Sponsored Products campaigns and daily budgets.